**Is there a prompt trick to get Claude to base its answer on the passages that matter in a long report?**

Ask for quotes before the answer. On long document tasks with current Claude models (Claude 4.6 and later models, and Claude Haiku 4.5), having Claude quote the relevant parts first helps it focus on that content and ignore the rest of the document. One pattern collects the excerpts in `<quotes>` tags, then asks for the answer, based on those quotes, in a second tag such as `<info>`. Place an instruction like this after your documents:

```text
Find quotes from the report that are relevant to shipping delays. Place these in <quotes> tags. Then, based on these quotes, list the causes of the delays. Place your list in <info> tags.
```